**Legal status of the claim-chart element templates**

The element templates of the claim-chart skill, in Anthropic's claude-for-legal repository, list the elements of common civil causes of action and affirmative defenses. They state their own limit directly: "Templates are a baseline, not an authority. The controlling pattern instruction or statute always controls." A pattern instruction here means a jurisdiction's pattern jury instruction, such as CACI in California or NYPJI in New York.